**My long Claude responses get cut off mid-sentence. Can I get the rest instead of regenerating?**

*I asked for a 20,000-word guide through the Claude API, and it hit the length limit halfway through a sentence. Do I really have to throw that away?*

You can keep it. Resumable Messages, a beta feature of the Claude API, lets a single assistant turn stretch across several requests. When a long response pauses, the API can return a resumption token. You send that token in a later request, and Claude carries on from the point where it stopped instead of beginning a new guide. The result is one assistant turn assembled from the output of more than one request.